# How to Track Participants in Zoom Component View

These steps read and follow the people in a meeting embedded with Zoom Meeting SDK Web Component View, where `client` comes from `ZoomMtgEmbedded.createClient()`. The calls are those in the Component View skill of the partner-built Zoom plugin in anthropics/knowledge-work-plugins.

1. Read the present state. `getCurrentUser()` returns the current user, `getParticipantsList()` returns every participant, and `isHost()` checks for the host role. The skill's examples use none of them with `await`.

```javascript
const currentUser = client.getCurrentUser();
const participants = client.getParticipantsList();
const isHost = client.isHost();
```

2. Subscribe to changes with `client.on('event-name', callback)`. Each user event passes an array: newcomers for `user-added`, departures for `user-removed`, and users with changed properties for `user-updated`.

```javascript
client.on('user-added', (payload) => {
  payload.forEach(user => {
    console.log('Name:', user.displayName);
  });
});
```

3. Change a user's name when needed by awaiting `client.rename(userId, 'New Name')`.

4. Add meeting actions next to the participant list if the interface needs them. Screen sharing runs through `await client.startShareScreen()` and `await client.stopShareScreen()`, and cloud recording through `await client.startCloudRecording()` and `await client.stopCloudRecording()`.

5. Unsubscribe once a listener is no longer wanted. The matching call is `client.off('event-name', callback)`, which takes the event name and the callback just as `on()` does.